**Worked example: one page of a Jira Cloud JQL search**

The call below uses the conventions of the Jira Cloud endpoint reference in the `jira-api` skill of anthropics/claude-tag-plugins. `${JIRA_BASE}` is the site URL, such as `https://your-domain.atlassian.net`.

```bash
curl -u "email:api_token" -X POST \
  -H "Accept: application/json" \
  -H "Content-Type: application/json" \
  -d '{"jql":"...","fields":["*navigable"],"expand":"changelog,renderedFields","maxResults":50}' \
  "${JIRA_BASE}/rest/api/3/search/jql"
```

The `-u` option makes curl build the header `Authorization: Basic <base64(email:api_token)>`. `Accept: application/json` goes on every request, and `Content-Type: application/json` appears here because the request has a body.

The `"..."` marks the JQL query, which must be bounded by at least one filter clause. Passing `fields` matters, since the default returns `id` only. The choices are `"*navigable"`, `"*all"` (which is slow) or an explicit list of fields. Unlike `fields`, `expand` is one comma-delimited string. It can include `changelog`, `renderedFields`, `names`, `schema`, `transitions` and `editmeta`. The body also accepts `properties`, `fieldsByKeys`, `reconcileIssues` and `nextPageToken`.

A `maxResults` of 50 matches the default. A value as high as 5000 is possible when the request asks only for `id`/`key`, which this one does not.

Jira answers with `{issues, isLast, nextPageToken}` and gives no total count. To continue, the same request is repeated with the returned token added to the body as `nextPageToken`. When a response arrives without the token, it is the last page.